Marta runs IT for a language school and is writing a script to export every staff account from Zoom. The list is too long to arrive in one response, so she needs a way to ask for the next batch.

The Zoom REST API splits long results into pages. The `build-zoom-rest-api-app` skill, part of the partner-built Zoom plugin for Claude in the anthropics/knowledge-work-plugins repository, answers "How do I paginate results?" in its Quick Reference with one instruction: use `next_page_token`.

The skill also explains why. The older `page_number` parameter is legacy and is being phased out, while `next_page_token` is the recommended approach. Marta should therefore build her loop around `next_page_token` and leave `page_number` out. For the detail, the skill points her to its Common Issues file, `troubleshooting/common-issues.md`.